**Does Anthropic's own security team use Claude Code internally, and for what?**

It does, according to an Anthropic article dated May 12, 2026, titled "How Anthropic's cybersecurity team built a threat detection platform with Claude Code." In it, Jackie Bow, technical lead for Anthropic's Detection Platform Engineering team, described how her team used Claude Code to build security tools. The tools she discussed automate alert triage and accelerate investigations, and Anthropic's summary adds that they "transform how security analysts work." Claude Code's role in this account was as the means of building the threat detection platform and its tooling.